For a product demo, a patent-search startup wants a split screen showing two subagents writing side by side inside one Claude Managed Agents session. Today each pane stays blank until its subagent's finished text lands.

Event deltas, which preview text while the model is still generating it, solve the blank panes. They were already on the session-level stream, and on July 22, 2026 they were extended to session thread streams. The thread endpoint accepts the same `event_deltas[]` query parameter as the session-level stream:

```
GET /v1/sessions/{session_id}/threads/{thread_id}/stream
```

One limit shapes the design: a connection previews only the thread it is reading. A single connection cannot feed both panes, so the demo opens two streams, one per subagent's `thread_id`, each with `event_deltas[]` passed.